Anthropic's policy on government requests for user information sets valid legal process as the condition for disclosure. When a government asks for information about customers or end users of Anthropic's services, Anthropic does not hand it over unless the request comes through such process. The policy carries one exception: if Anthropic believes there is an emergency that may result in imminent physical harm or death, and that providing the information without delay may avert the emergency, it will make an exception and disclose without that process.